**Four beliefs about Claude Managed Agents in PHP, checked**

In Claude Managed Agents, an agent is a stored configuration and a session is a run that refers to an agent. The PHP SDK exposes both under `$client->beta`. Developers new to the feature often bring these four assumptions with them.

*"I can open a session first and describe the assistant later."* False. A session needs an agent that already exists. The order is fixed: `$client->beta->agents->create()` comes first, and `$client->beta->sessions->create` comes after it with a reference to that agent.

*"Each session needs its own model and system prompt."* False. `model`, `system` and `tools` are set on the agent object, and a session that points at the agent works with them. The exception is a session that passes the `agent_with_overrides` form of `agent`, which changes those values for that single session.

*"An agent disappears once its session is over, so I should make a fresh one per request."* False. Agents are persistent. Create one once, keep the ID that `agents->create` returns, and hand that ID to every later `sessions->create` call. The create call does not belong in the request path.

*"The client constructor needs my API key as an argument."* False. For local development the preferred form takes no arguments and resolves credentials from the environment:

```php
use Anthropic\Client;

$client = new Client();
```

The form `new Client(apiKey: 'your-api-key')` exists for the case where one specific key has to be injected. A key should not be hardcoded.